A consultancy sells a report-writing tool that each client runs in its own cloud account. One client buys through AWS, another through Google Cloud, and a third through Microsoft. The lead developer wants paused Claude responses to be picked up again, but only if one design can reach all three clients.

Resumable Messages, which lets an application resume a turn with further requests, is available in beta on each of these platforms:

- Claude API
- Amazon Bedrock
- Amazon Bedrock (bedrock-runtime)
- Claude Platform on AWS
- Claude Models on Google Cloud (Anthropic managed)
- Claude Models on Google Cloud (Google managed)
- Microsoft Foundry

All three clouds are therefore covered, with beta status everywhere. The Bedrock clients need a closer check: neither Bedrock option offers the feature in AWS GovCloud, and bedrock-runtime supports it through InvokeModel only, not Converse. The beta header is `resumption-2026-10-08`.